**Finding `extensions.worktreeConfig` enabled after using Claude Code**

If `extensions.worktreeConfig` shows up as enabled in a repository's shared `.git/config`, a sparse worktree is one explanation. Git turns that extension on while a sparse worktree is present. Claude Code creates sparse worktrees, meaning worktrees holding just selected directories and the root-level files, when its settings.json lists directories under `worktree.sparsePaths`.